**The `_meta` field in a subregistry's `server.json`**

`_meta` is the field through which a subregistry, an aggregator that implements the OpenAPI spec of the MCP Registry (in preview), injects custom metadata into a server's `server.json`. User ratings, download counts, and security scan results are examples of such metadata. The recommended practice is to put it under a key that reflects the subregistry, like `"com.example.subregistry/custom"` in this excerpt:

```json
"_meta": {
  "com.example.subregistry/custom": {
    "user_rating": 4.5,
    "download_count": 12345,
    "security_scan": {
      "last_scanned": "2025-10-23T12:00:00Z",
      "vulnerabilities_found": 0
    }
  }
}
```